Amara runs infrastructure for a logistics firm. A colleague's MCP server works as a local process, and she now wants it running on several machines over HTTP without maintaining a second codebase. With v2 of the MCP TypeScript SDK, the same `createServer()` factory, the function that builds an `McpServer` and registers its tools, serves both cases.

The two entry points differ in how often they call it. `serveStdio(createServer)` calls the factory once for the stdio connection. `createMcpHandler(createServer)` calls it once per HTTP request. Because each request gets its own instance, the HTTP server keeps no state between requests and scales horizontally as-is.

One file can serve both transports. The complete example in the mcp-builder skill's Node/TypeScript v2 guide picks between them by reading the `TRANSPORT` environment variable, and Amara can follow that arrangement.